# Exit Codes and Resource Limits in nf-core Pipelines

The bio-research plugin in Anthropic's knowledge-work-plugins GitHub repository includes a skill called nextflow-development. One of that skill's reference files, `troubleshooting.md`, collects quick fixes for common problems with nf-core pipelines, which are run with Nextflow. Its topics are exit codes, HPC and Singularity issues, pipeline failures, problems particular to RNA-seq, Sarek and ATAC-seq, resource management and where to get help.

An exit code is the number a process reports when it ends. Citing the nf-core docs, the troubleshooting reference ties six codes to running out of memory. Codes 137 and 143 are fixed with `--max_memory '32.GB'`, or with `'64.GB'` for whole-genome sequencing (WGS). Codes 104, 134, 139 and 247 have the same cause, and for them the advice is simply to increase `--max_memory`.

Code 1 is different. It marks a general error, so the number alone does not name the cause, and the details are in the `.nextflow.log` file.

The reference also notes that most pipelines retry automatically before they fail, first with 2x resources and then with 3x.

Limits on processors, memory and time are passed as flags, as in this example:

```bash
--max_cpus 8 --max_memory '32.GB' --max_time '24.h'
```

Three shell commands show what the machine has available:

```bash
# CPUs
nproc

# Memory
free -h

# Disk
df -h .
```